`build-connector` is a skill in Anthropic's Small Business plugin that appears in the Branch C sample transcript of the `smb-onboard` skill. In that transcript it checks the connector directory and confirms that no native connector exists for the owner's field-service tool, ServiceTrade. It then finds the tool on Zapier with work-order actions and sends the owner a link to connect it. The owner clicks the link and signs in on Zapier's page.